**Q: After a configuration error I opened `~/.claude.json` and my Claude Code setup isn't in there anymore, MCP servers included. Is it gone for good?**

Possibly not. Search `~/.claude/backups/` and your home directory for a `.claude.json.corrupted.<timestamp>` file that still contains your configuration. Fix its JSON, then copy it over `~/.claude.json`.

If you can't find one or can't repair it, follow the same steps with a `.claude.json.backup.<timestamp>` file that has your configuration. Only when none of these files has it do you start over: rename `~/.claude.json` and add your MCP (Model Context Protocol) servers again with `claude mcp add`.